Anyone looking for the data of the anthropics/healthcare contracts skill should search under the server's name, `documents`, because the directory is not named `contracts`. Every checkout uses the same database, and deleting it is safe; the engine's schema version check gives users that same instruction. To learn which corpora exist, the contracts `verify` skill says to query `corpus_documents.corpus` instead of guessing names. The file itself is `data.sqlite`, at this path:

```
~/.claude/data/healthcare/documents/data.sqlite
```